Sharing a creation page does not make two claude.ai keys interchangeable. An owner who opens **Organization settings**, selects **API** (`claude.ai/admin-settings/api-access`) and wants to call the Compliance API has to create a Compliance Access Key. The other key available there does not work with the Compliance API, since its purpose is the Claude Enterprise Analytics API. That second type is the Analytics API key.